A developer has just been handed an old system that she has never opened and told to modernize it alone. She wonders how far one person can get in a few months. Anthropic's customer case study on Capitec, the South African bank, describes an engineer in that position who rebuilt internet banking with Claude Code. He had never seen the codebase and spent his first week questioning whether the mission was possible. Then he attached the repository to Claude Code and started working through it. Within four months he had chosen a framework, planned how to take the system apart, and decided to retire the old internet banking APIs in favor of the app's more modern backend. The build reached staff pilot in that time. "What he showed me after a month, I was truly shocked," said Group CIO Andrew Baker.